**Ticketmaster plugin for Claude: just two tools, correct? What are their names?**

Correct, there are two. The Ticketmaster plugin's listing in the Claude marketplace on claude.com shows these names under its Tools heading:

- `find_tickets`
- `unified_search`

Both identifiers are written in lowercase with an underscore between the words. The listing gives the tool names alone, without a separate description for either one. For the plugin as a whole, it carries the tagline "Search Ticketmaster For Events And View Tickets". No other tools appear on the Ticketmaster listing besides `unified_search` and `find_tickets`.